**Client changed their mind: they want a written report, not slides. How much of my Claude API call has to be rewritten?**

Two values. In a Messages API request that uses a pre-built Agent Skill, replace the `skill_id` inside `container.skills` and rewrite the user prompt. For a Word document, `pptx` becomes `docx`. These are the changed arguments in Python:

```python
container={
    "skills": [{"type": "anthropic", "skill_id": "docx", "version": "latest"}]
},
messages=[
    {"role": "user", "content": "Write a 2-page report on the benefits of renewable energy"}
],
```

Leave the code execution tool in `tools`, because Skills require it whatever the format. The `model` (for example `claude-opus-5-6`) and `max_tokens` can stay too. If the brief changes again, `xlsx` gives a spreadsheet and `pdf` gives a PDF.